**Q: I assumed Base44 only started using Claude once Fable 5 arrived. Is that right?**

No, the relationship is older than Claude Fable 5. According to Anthropic's July 2026 customer story, Claude models have powered the app generation engine of Base44, the vibe-coding platform, since it launched in early 2025. Yoav Orlev, Base44's Head of Product and first employee, had seen his team build on every Claude model since Sonnet 4. What changed with Claude Fable 5 was the kind of work Base44 handed over. Orlev suggested that the earlier Claude models running app generation couldn't be trusted with changes to the platform's own core, whereas his team gave Fable 5 jobs such as rebuilding Base44's system prompt.